**The `review` and `failed` statuses**

`review` and `failed` are the two `status` values that the Claude Compliance API security posture response rates `failed`. The status `review` occurs only on automatic controls and means that the current value is looser than the recommended one. The status `failed` occurs on automatic and manual controls. It means either that the current value does not meet the recommended value, or that an attestation omitted from the response produces this result. Despite the similar name, `review` has no connection to `review_due`, which is a value of an attestation's `state`.